The authorization endpoint for signing in with Claude (Beta Service), `https://auth.claude.com/oauth/authorize`, doesn't always send the person back to your app. A standard authorization request ends on an error page with no redirect in two cases. In the first, a parameter is missing or invalid, and the request has to be corrected in your code. In the second, the request asks for a scope that isn't allowed for the app, so turn that scope on from the **Permissions** tab or remove it.